**Q: My `anthropic_beta_agent` already has an allowlist for web search. I assume I can add a blocklist on top to cut out an ads subdomain?**

That combination is not allowed. In the Anthropic Terraform provider, `blocked_domains` cannot be combined with `allowed_domains` in the `web_search` config of the `anthropic_beta_agent` resource, so you have to choose one. `blocked_domains` is a List of String that makes the web search tool never return results whose host is one of the listed domains or a subdomain of one. `allowed_domains` works the other way and returns only results from the listed domains and their subdomains.

If blocking suits your case better, remove the allowlist and set:

```terraform
blocked_domains = ["ads.example.com"]
```